**Is 25 iterations allowed for an outcome?**

A value of 25 is over the limit: an outcome defined in the beta Claude Managed Agents API can be given 20 iterations at most. Setting nothing results in 3. A developer who wants more than the default writes the number into the `user.define_outcome` event, in the field named `max_iterations`, as this event does with the highest permitted value.

```json
{
  "type": "user.define_outcome",
  "description": "Build a DCF model for Costco in .xlsx",
  "rubric": { "type": "file", "file_id": "file_01..." },
  "max_iterations": 20
}
```